**Q: Since I shrank the task budget on my Claude agent, the reports it produces cover less ground. Coincidence? Can I just top it up when a run gets low?**

Probably not a coincidence. A task budget is the token allowance shared by all requests in an agent loop on Claude Platform, and the model watches it count down. When it is too tight, Claude can stop early or scale the task down, which would show up as thinner reports.

Topping it up has its own cost: changing a task budget in the middle of a task invalidates the prompt cache. Choose the value before the task starts, set it above what healthy tasks need, and run your eval to confirm that quality holds, since pressure to finish can reduce it.